**Q: If we quote a happy client on our site or show an award from an outside firm, what do the disclosure templates in Claude for Financial Advisors have us say?**

A: The SEC compliance checklist in Anthropic's Claude for Financial Advisors plugin, dated July 2026, has one template for each case, to be adapted to the firm's approved language. The testimonial template covers client status, compensation and conflicts: "This testimonial was provided by a current client [/ non-client]. [No] compensation was provided. [Material conflicts: ...]" The third-party rating template gives the rating, award date, period, provider and any payment: "[Rating] awarded [date] for [period] by [provider]. [Compensation [was/was not] paid to receive or promote the rating.]"